**Editing a prompt in an external editor, and related additions**

Writing a Claude Code prompt in the system's configured text editor is done with Ctrl-G. Completing shell commands with tab in bash mode, switching MCP servers on or off through an @mention or the `/mcp` command, and changing a tool's inputs from a PreToolUse hook were added alongside it. The terminal renderer was also rewritten for a smoother interface. These five changes together make up the Claude Code 2.0.10 release.